Every overridable field of `agent_with_overrides` (`model`, `system`, `tools`, `mcp_servers`, `skills`) obeys the same three rules when a Claude Managed Agents (beta) session is created. An omitted field is inherited from the agent version the session references. A field given a value replaces the agent's value completely. A field set to `null`, or to an empty array if it is a list, is cleared for the session. The clearing rule holds without exception only for `system` and `skills`. `model` can never be cleared, while `tools` and `mcp_servers` return a 400 error under certain conditions.